A ride-sharing team renames its old backend from `acme/api` to `acme/api-v1` and gives a rewritten backend the name `acme/api`. Claude should now write only to the rewrite, but its Claude Tag Bundle holds the old repository.

With Update Bundle Repositories in the Claude Tag API (beta, open only to Claude Enterprise organizations), the outcome depends on the write access list sent. `["acme/api"]` returns `repository_renamed`, mapping `acme/api` to `acme/api-v1`. `["acme/api-v1"]` changes nothing. `["acme/api", "acme/api-v1"]` grants both repositories.

Granting only the repository that took the name requires two requests. The first sends both entries:

```json
{"repositories": ["acme/api", "acme/api-v1"]}
```

The next sends just the reused name:

```json
{"repositories": ["acme/api"]}
```